**Am I right that the Task 2 spreadsheet gets reused later in the initiating-coverage workflow, and for more than valuation?**

You are. In the initiating-coverage skill from Anthropic's anthropics/financial-services repository, the financial model built in Task 2 (Financial Modeling) feeds three later tasks. Task 3 (Valuation) takes its projected financials and its DCF inputs, the figures prepared for the discounted cash flow valuation. Task 4 (Charts) draws on its data for revenue trends, margin charts and scenario comparisons. Task 5 (Report Assembly) uses its financial data for the report's tables and analysis.